# Decision Guide: Which Part of Maryland Community Compass Fits the Question?

Maryland Community Compass, a Maryland neighborhood development data platform that can be added to Claude, has four areas of capability: Find Funding, Site Feasibility, Community Plans, and Neighborhood Insights. The kind of question determines where to look.

**If the question is how to pay for a project,** use Find Funding. It draws on more than 100 sources to aggregate thousands of federal, state, and philanthropic programs, covering grants, loans, tax credits, and technical assistance. The platform's Claude marketplace listing ranks it among the most comprehensive databases of public and private funding in Maryland.

**If the question is about one piece of land,** use Site Feasibility. Evaluation happens at the parcel level across hundreds of federal, state, and local datasets. These take in property records, environmental cleanup sites, historic register listings, conservation easements, green infrastructure, Baltimore City Vacant Building Notices, and Maryland's place-based program overlays, which include Opportunity Zone, Enterprise Zone, and Sustainable Community.

**If the question is what a published plan says,** use Community Plans. More than 150 comprehensive, small-area, and neighborhood plans are held there, each searchable inside, with citation-ready PDF URLs. Asking how Baltimore City's comprehensive plan treats affordable housing is a typical case, and the related tools are `list_community_plans`, `read_community_plan`, and `search_community_plan_text`.

**If the question is about conditions in an area,** use Neighborhood Insights. It reports dozens of metrics by census tract, including poverty, tenure, cost burden, rental vacancy, and permits, and gives state and county medians as points of comparison.